Two founders are comparing payment models. One builds a prompt-testing dashboard for AI engineering teams, and the other builds a recipe app for home cooks. Both like the idea of users paying Anthropic for their own Claude usage.

Linked billing, in beta on the Claude API, lets customers pay for in-product usage through their own Claude organization. It suits products whose users are mostly Claude Platform customers who have such an organization. The dashboard's audience probably matches that description, while home cooks probably don't.

The developer has a requirement to meet as well. To offer Linked billing, the founder's own organization must pay Anthropic directly, using either prepaid credits or invoiced billing. The dashboard founder should confirm that her organization pays in one of those two ways before building the integration.